**To save time, can I slip my lower-effort variant into the very first run, next to the setup we ship today? This is for speeding up a Claude API service that already has an eval.**

Keep it out of that run. A measured latency search, which weighs many latency changes to a Claude API workload on an eval, opens with a baseline run that carries no candidate of any kind. The only thing in it is your current setup, executed twice, side by side, over the same tasks. Your lower-effort variant gets its turn afterward, in a pass where it runs interleaved with the baseline. Running the unchanged setup against itself first shows how far two identical runs drift apart, and you want that figure before judging any change.